Consider an assistant built on the Claude API that resends its system instructions, its tool definitions, a large context document, and the conversation so far with every turn. All four kinds of repeated content are worth caching if the goal is to get the most throughput out of the current rate limits. To see how well the caching works and adjust it, the developer checks the cache hit rate at `platform.claude.com/spending/api-usage`, the Usage page of the Claude Console.